**17% off per task without a lower pass rate**

The agent made just as many calls but wrote 34% fewer output tokens, and that accounted for a saving of 17% per task on tau2-bench retail ($0.119 USD, down from $0.142 USD). Accuracy held: a 76.0% baseline was followed by readings of 77.2% and 77.8%. The model was Claude Opus 5 on the Claude API with caching enabled, in Anthropic's September 2026 measurements, and the one thing changed was its effort setting, lowered from the default to `low`.